`max_documents` caps how many articles the March 2024 Claude Cookbook RAG demo for Claude and MongoDB processes. The Python notebook sets it to 500 because of the rate limit on the VoyageAI API, the service that creates the embeddings. When the pandas DataFrame `combined_df` has more rows than the cap, a slice keeps only the first 500.

```python
max_documents = 500
if len(combined_df) > max_documents:
    combined_df = combined_df[:max_documents]
```